**Q: `/resume` doesn't work from the Claude mobile app when I'm controlling my laptop's Claude Code session. Same for `/claude-api`. Am I missing a setting?**

These are local-only commands. Under Remote Control, the Claude Code feature that connects the Claude app or claude.ai/code to a session on your machine, commands such as `/resume` and `/claude-api` don't work when you type them from mobile or web.

The `/claude-api` limit covers only typing the command. Claude can still load the `/claude-api` skill automatically in a session you're driving from mobile or web. Many other commands do work remotely, including `/compact`, `/context`, and `/usage`, along with argument forms such as `/model sonnet`.